**Q: We aren't ready for everyone on the Claude apps gateway to jump to the latest Opus and Sonnet. How do I hold them on versions we've already tested?**

Pin the versions with two environment variables in the developers' managed settings: `ANTHROPIC_DEFAULT_OPUS_MODEL` and `ANTHROPIC_DEFAULT_SONNET_MODEL`. These settings keep gateway sessions on Opus 4.7 and Sonnet 4.6:

```json
{
  "env": {
    "ANTHROPIC_DEFAULT_OPUS_MODEL": "claude-opus-4-7",
    "ANTHROPIC_DEFAULT_SONNET_MODEL": "claude-sonnet-4-6"
  }
}
```

The same two variables are the way to use custom model IDs. Pinning is worth settling before developers update to Claude Code v2.1.352 or later, since from that version the default becomes the newest Opus that the Claude apps gateway offers and the `sonnet` alias uses the newest Sonnet.